A researcher may need fresh ideas, a rigorous view of risk, a suitable way to measure success, a decision on which parameters to fix, or a path forward when a project runs into adversity. One Claude workflow addresses each need in turn: structured "intuition pumps" for ideas, assumption analysis for risk, selection of appropriate success metrics, strategic parameter fixing, and decision trees for setbacks. That workflow is the Scientific Problem Selection skill.